An operations lead at a freight brokerage wants her offer letter set up for electronic signature without clicking through every screen herself. Phase 6 of the worked example for the job-post-builder skill, in Anthropic's Small Business plugin, describes the browser flow that Claude is expected to follow in DocuSign.

Claude navigates to `https://app.docusign.com`, confirms the login state and clicks "Start → Send an Envelope". It uploads the offer letter, which is `Senior-PM-Offer-Letter.docx` in the made-up sample, and asks: "What's the candidate's full name and email address?" It adds the candidate as Signer, and adds the user as CC if requested. The subject names the role and company: `Offer of Employment — Senior Product Manager at [Company Name]`. Claude places Signature and Date Signed fields on the acceptance line, then saves the envelope as a draft without sending it.